**`read:compliance_org_settings` isn't offered when I create a Compliance Access Key. How am I meant to read organization settings from the Claude Compliance API?**

Its absence is expected. That scope is retired, it authorizes no request, and it cannot be selected or granted on a new key. Choose `read:compliance_org_data`, the scope shared with the other organization endpoints, and call:

```text
GET /v1/compliance/organizations/{organization_id}/settings
```

When a key is refused on this endpoint, the 403 `permission_error` message gives `Needed one of: ['read:compliance_org_data', 'read:org_audit']`. The second entry is the read-only audit scope that covers every Compliance API read endpoint, so a key holding it is accepted as well.